Estimating work for a moving-quote collector, a freelancer lists the web abilities the agent needs: go to a mover's site, see what is on the page, click, take a picture of the screen. She budgets one tool definition per ability and expects the list to grow.

Claude Platform's browser use tool replaces that list with a single entry in the Messages API `tools` array:

```json
{ "type": "browser_toolset_20260801" }
```

This is a toolset, a bundle of individual tools called members. The one entry gives Claude 27 member tools by default. Her four abilities map to `navigate`, `read_page`, `left_click`, and `screenshot`, all in the default set. Four more members become available when the optional members are enabled.

Her estimate still needs time for execution, because her application runs each member call against its own browser automation.